Two hundred developers at a fintech company use Claude Code daily, and the platform lead hears that the Claude Enterprise admins are about to start controlling outside tools by team. He assumes this concerns the chat app alone. It reaches his developers too.

Connector permissions let custom roles govern which connectors, and which tools on them, members can use. Enabling them in an organization that uses Claude Code also applies the organization-wide tool policy to Claude Code. This affects all members, and it can only narrow tool access in Claude Code, never widen it. Where Claude Code is widely deployed, the policy should be reviewed before enablement. The platform lead asks an Owner to go through the organization-wide tool policy under Organization settings > Connectors with him and check that tools his developers depend on aren't restricted there.